External auditors are due in three weeks, and Wei, a financial reporting manager, wants someone to go through the draft balance sheet, income statement, and cash flow statement first. He is worried about figures that disagree between pages and about items left out.

Statement auditor is the relevant template from Anthropic. It reviews financial statements for three qualities: consistency, completeness, and audit-readiness. Consistency speaks to Wei's mismatched figures, completeness to the missing items, and audit-readiness to his deadline.

It is one of Anthropic's ten pre-built agent reference architectures for financial services work and belongs to the finance and operations group. A reference architecture packages the skills, tools, and data connections for a specific workflow into a template, which Wei's firm can customize to its own review steps and data sources. Wei's team stays in the loop, reviewing, iterating on, and approving the agent's outputs before anything moves downstream.